**Q: My understanding is that the MakeBox salon plugin can reschedule and cancel appointments, but waits for a go-ahead first. Is that correct?**

Correct. In Beauty Salon CRM by MakeBox, a Claude marketplace plugin, the `salon-bookings` component books, moves or cancels a visit after approval. The same component also shows a salon's day or week organized by stylist and finds free times. It is intended for moments when someone at a hair, nail, lash or barber salon asks things like what is on today or who is free. The plugin does this work with a CRM connected through MakeBox, either MakeBox CRM or the salon's own GoHighLevel.